**The pause after a 429 response in a Java program**

After a Claude API call comes back with 429 Too Many Requests, a Java application using Anthropic's SDK does not resend it at once. The Anthropic Java SDK holds off between attempts, for this status and for the other errors it retries. A short exponential backoff sets the delay when the response names no waiting time. When the response does name one, it does so in the `retry-after` header, and the SDK waits as long as that header says.